**Recipe: a reusable "save to disk" helper for Claude Files API downloads (C#)**

*Goal:* given a file ID and a local path, write the file's content to that path.

*Requires:* Anthropic C# SDK 12.41.0 or newer. The Files API is out of beta, and from that version it is reached through `client.Files` with no beta header. Code that still sends `files-api-2025-04-14`, the header from the beta period, should be moved off it.

```csharp
using System.IO;
using System.Threading.Tasks;
using Anthropic;

AnthropicClient client = new();

await SaveFile(client, "file_011CNha8iCJcU1wXNR6q4V8w", "output.csv");

static async Task SaveFile(AnthropicClient client, string fileId, string path)
{
    using var download = await client.Files.Download(fileId);
    await using Stream body = await download.ReadAsStream();
    await using FileStream target = File.Create(path);
    await body.CopyToAsync(target);
}
```

*How it works.* `Download` takes the ID as a plain string and hands back an `HttpResponse`. The helper then needs three more statements. The first opens the response body with `ReadAsStream()`, the second creates the destination with `File.Create`, and the third copies one stream into the other with `CopyToAsync`.

*Disposal.* Three objects are open during the copy, and each has its own declaration. The response is held by `using var download`, while the body stream and the target file are both held by `await using`. All of them are released when the method ends.

*Variation.* A caller that wants the content in memory as text has no need for a target file. The same `HttpResponse` offers `ReadAsString()` for that case, so the stream, the `FileStream` and the copy all drop out.